`Client::from_env()?` creates the Claude API client in the Anthropic Rust SDK. The quickstart calls it inside an async `main` that carries the `#[tokio::main]` attribute and returns `anthropic::Result<()>`. `Client` is imported from the crate root, while `MessageCreateParams`, `MessageParam` and `Model` are imported from `anthropic::types::messages`.

```rust
use anthropic::{
    Client,
    types::messages::{MessageCreateParams, MessageParam, Model},
};

#[tokio::main]
async fn main() -> anthropic::Result<()> {
    let client = Client::from_env()?;
    Ok(())
}
```